Before letting his team rely on ready-made AI instructions, a general counsel at a manufacturing company asks one thing: who wrote them? He wants to know whether the authors have done legal work themselves.

For the Lawve AI plugin, the answer comes from its listing in the Claude marketplace. According to that listing, the legal AI skills in its library, each a set of instructions for a specific workflow, are written by three groups: practicing lawyers, in-house counsel and legal technologists. The listing describes the instructions as "practitioner-authored" and the library as curated. This account of the authors is the listing's own claim. The general counsel can also look at the work directly, since Lawve AI lets a user search the catalog from inside Claude and preview a skill's instructions.